**Reading the date suffixes on Claude API web tools**

Each version of the Claude API's server-side web search and web fetch tools ends in a date, and several rules depend on that date. The table orders them from oldest to newest.

| Version | What the date means |
| --- | --- |
| `web_search_20250305` | Previous web search version. Still available, without dynamic filtering. |
| `web_search_20260209`, `web_fetch_20260209` | Dynamic filtering is supported in these versions and all later ones. |
| `web_fetch_20260309` | `use_cache: false` is accepted from this version onward. |
| `web_search_20260318`, `web_fetch_20260318` | Later than both thresholds above. |

Dynamic filtering means that Claude writes code, executes it, and uses it to filter search results before they take up room in the context window. The gains are accuracy and token efficiency. A suitable tool date is only half of the requirement, because the model must be Claude 4.6 or later, a group that includes Fable and Mythos.

The `use_cache: false` option has its own threshold. `web_fetch_20260209` supports dynamic filtering but predates the option. The option skips the fetch cache, and it should be used only when a user asks for fresh content or a page changes quickly.

The `_20260209` threshold also constrains a neighboring tool. An application that wants code execution for its own data analysis, file processing or visualization can declare it next to web tools dated `_20260209` or later, and the version should be `code_execution_20260120` or later. The API rejects older code execution versions in that combination.